**First time running Claude Managed Agents on our own machines, using Go. During a test I made the MCP server we wrapped hang on purpose, and the agent only got an error after more than five minutes. Is something broken?**

That timing is expected if your MCP client has no timeout. In the Go SDK's self-hosted worker, a hung call to a wrapped MCP server becomes an error tool result only when a backstop, meaning a fallback limit, fires. For Go, the backstop is the worker's tool call limit, which fires after 325 seconds.

To avoid waiting for that limit, put a timeout on the MCP client. The Python SDK's worker behaves the same way at 325 seconds. Claude Managed Agents is a beta feature that uses the `managed-agents-2026-04-01` header.